Can an agent in the Claude Managed Agents beta use tools from a private Model Context Protocol (MCP) server? It can, and the route to a private server is MCP tunnels. A remote server with an exposed HTTP endpoint is the second supported type, alongside private servers behind tunnels. Telling the agent which servers it has is the job of the MCP connector, where servers are declared on the agent.